What was denied determines the status code that the Claude API sends back. If the organization is not enabled for a beta header in the request, the result is a 400. If the requested model is one that the organization cannot use, the result is normally a 404 and not a 403. When the operation itself is off limits to the organization or workspace behind the credential, the answer is 403 Forbidden, whose error type is `permission_error`.